Sixty entries arrive for a student science fair, and the organizer's developer plans one helper agent per entry, all summarizing at the same moment under a lead agent.

With a roster, the listed agents that a lead agent delegates to, that plan hits a ceiling. A Claude Managed Agents (beta) session holds at most 25 child threads at once, each thread being one delegated agent's separate conversation. Sixty pieces would have to go through in batches. Any task with more pieces than those 25 threads can hold calls for a dynamic workflow run, in which the server executes an agent-written program that runs many agents in phases and finishes the pieces without batching.

```json
"multiagent": {"type": "multiagent_20261001", "workflows": {"type": "enabled"}}
```

The `system` prompt should tell the agent to start a run when many entries come in. Every agent in the run uses tokens, so the session needs a budget.